**Questions and answers on `sources` in the Claude Tag Slack workspace data source**

These answers cover `anthropic_beta_claude_tag_slack_workspace`, a data source in the Anthropic Terraform provider, which is in public beta. Its `sources` attribute states the settings level that each value in `settings` comes from.

*Do `sources.model` and `sources.instructions` use their own level names?*
No. Both repeat the nested attributes of `sources.guest_policy`. The set has six members: `default`, `slack_default`, `slack_workspace`, `slack_channel`, `slack_parent_channel` and `slack_grid_channel`.

*Can a configuration assign any of them?*
They cannot be assigned, because all six are read-only under each of these settings.

*What is inside `slack_parent_channel`?*
It holds one read-only string, `slack_channel_id`. The value is the parent channel's identifier and has the prefix `slch_`. This shape applies under `sources.environment_id`, `sources.guest_policy` and `sources.instructions`.

*Is the field named after the parent?*
The field name does not mention the parent. The attribute is simply `slack_channel_id`, so a full path reads `sources.environment_id.slack_parent_channel.slack_channel_id`.

*How is the workspace level identified?*
Under those same three settings, `slack_workspace` has a single read-only string, `slack_workspace_id`. It is the workspace's identifier and begins with `slws_`, the prefix that the data source's own `id` also uses.

*Is that Slack's identifier for the workspace?*
It is a different value. Slack's identifier starts with `T`, such as `T0123ABCD`, and appears in the data source as `slack.workspace_id`. The optional `find_one_by.slack_workspace_id` argument takes Slack's identifier, even though it shares a name with the `slws_` field found under `slack_workspace`.